**Q: So a chat message mentions a file, and I have its ID. What can I actually do with that file through Anthropic's Compliance API? I'd like to look at its details before pulling down the whole thing.**

A: Three operations are available for a file referenced in chat messages, all keyed by `claude_file_id`:

```
GET    /v1/compliance/apps/chats/files/{claude_file_id}
GET    /v1/compliance/apps/chats/files/{claude_file_id}/content
DELETE /v1/compliance/apps/chats/files/{claude_file_id}
```

The first call fits what you describe, since it retrieves the file's metadata without downloading the content. The sibling `/content` endpoint downloads the binary content when you want the bytes. The `DELETE` call permanently deletes that specific file, and it is a destructive operation that cannot be undone.